Devon maintains Linux build hosts where the sandbox helper programs are installed in unusual locations. The company's main Claude Code policy arrives from claude.ai and says nothing about those paths, so he expects a local policy file to be skipped.

These keys are an exception. Under the default `"first-wins"` behavior, Claude Code takes most keys from one selected managed source, but it reads some from every admin source (remote settings, MDM or OS-level policies, and managed settings files). A lower-ranked MDM policy or file can set:

- `sandbox.bwrapPath` and `sandbox.socatPath`, the sandbox binary paths
- `sandbox.ripgrep`, the sandbox `ripgrep` binary
- `sandbox.filesystem.disabled` and `sandbox.network.strictAllowlist`
- `allowAllClaudeAiMcps`
- `forceRemoteSettingsRefresh`

Devon puts the binary paths in `/etc/claude-code/managed-settings.json`. Separately, a commit-trailer opt-out in `attribution`, or in the deprecated `includeCoAuthoredBy`, counts from any tier.